A newsroom's fact-checking agent pairs its own archive lookup with a tool that Claude executes internally. The code appends "Cite the article date" after every archive result. Some requests come back as 400 errors that name the other tool.

On the Claude API, one response can hold a client `tool_use` block and a `server_tool_use` block that has no result block yet, which means the server call is unfinished. Text placed after the `tool_result` blocks in that state ends the turn early. For a server tool that Claude called directly, the request then fails with a 400 error naming the unresolved tool.

The fix is a `user` message with only the client tools' `tool_result` blocks, sent with the same `tools` array. The API then runs the directly called server tool, and the next response begins with its result block.